On his first week as tenant administrator for a county government, Devon was told to review how Claude behaves for all of the county's departments. He opened the Claude for Government admin portal and clicked around without finding the screen that controls every department together.

What Devon needs is the tenant-level Config page, and the route to it has two parts. He should be in the tenant view of the admin portal, which covers the whole tenant, and from there go to **Settings > Config**. The view matters because a Config page also exists for each organization, reached by the same menu path after selecting **Switch to org view** and choosing the organization. From the tenant view, **Settings > Config** is where Devon sets tenant-wide defaults for product behavior and locks settings.